Document IDs are a key efficiency optimization when re-ranking, that is, when Claude reorders search results. The Claude Academy course on Claude with Google Cloud's Vertex AI recommends assigning each text chunk a unique ID ahead of time and asking Claude to return only those IDs in the preferred order. The alternative, requesting the complete text of each relevant document, wastes time while Claude copies large amounts of text. Returning IDs makes re-ranking much faster and still delivers the reordered results.